An alert rule at a travel-booking startup is meant to fire on unexpected writes to a new bucket for its Claude assistant. The developer writing it needs to know where Anthropic places trial objects and which identity handles them.

For Enterprise Frontier Safeguards customer-owned storage on Amazon S3, a beta feature that holds Sealed Safety Data in your own bucket, the answer is the `verify` IAM role and the `verify/` prefix. Through this role, Anthropic writes, reads, and deletes test objects and their versions under `verify/`, and lists object versions there. The role also reads the bucket's configuration. It can list `inventory/` and read the inventory report manifests stored under it.

On the bucket's KMS key, `verify` has `kms:GenerateDataKey`, `kms:Decrypt`, and `kms:DescribeKey`. None of the other six roles has `kms:DescribeKey`. The alert rule can treat these actions by `verify` as permitted.